Pilot status gives a project no exemption from privacy triage once real user or employee data is involved. The triggers are identical, the classification is applied in the same way, and a pilot whose processing requires a Privacy Impact Assessment (PIA) should get that assessment. Anthropic wrote this rule, aimed at the objection "Just a pilot", into `use-case-triage`, one of the skills of the privacy-legal plugin in the claude-for-legal repository.